Field technicians at a utility report that Claude for Intune stopped working on their phones. Dagny, who manages devices, wants to know whether the Claude organization itself began blocking it.

The Compliance API answers this through `GET /v1/compliance/activities`. In a `ClaudeOrganizationSettingsUpdated` activity, the `updates` entry `managed_mobile_apps_enabled` records whether the "Mobile app restriction" setting allows or blocks Claude for Intune.

```json
{
  "type": "managed_mobile_apps_enabled",
  "previous_value": null,
  "current_value": false
}
```

A `current_value` of false means Claude for Intune is blocked, which corresponds to the option "Block all mobile apps". True or null means the setting does not block it, as under "No restriction" and "Block unmanaged apps". A null `previous_value` means the value had never been saved, which has the same effect as true. The entry above therefore shows a move from allowed to blocked.